Tax season is approaching, and an accounting firm wants everyone on the same kind of Claude Enterprise seat to share one spending ceiling. Its developer has been hunting for a request that sets that number once, and has started looping over staff one at a time instead.

That request does not exist in the Spend Limits API, which serves Claude Enterprise organizations only (not Claude Console). The API writes nothing but per-user overrides, meaning a cap attached to one member through `POST /v1/organizations/spend_limits`.

The shared ceiling is a default. A member with no override inherits a spend limit from their group, seat-tier or organization default, and all three kinds are configured in claude.ai Organization settings. Set the seat-tier default there and keep overrides for individual exceptions. `GET /v1/organizations/spend_limits/effective`, called with an Enterprise Admin API key holding `read:spend_limits`, shows the limit that applies to each member.